An integration developer, Bertil, is connecting a warehouse app to a supplier's old inventory server. In his Claude Code cloud session, running in an Anthropic-hosted environment, Claude tries the endpoint with the preinstalled `curl` and gets `handshake failure`. Bertil spends a while rereading his allowed-domain list.

This error points somewhere else. The `curl` message that calls for checking the environment's network access is `CONNECT tunnel failed, response 403`. When a preinstalled tool such as `curl` reports `handshake failure`, the server it connects to might offer only outdated encryption.

That fix belongs on the server side. Bertil's next step is to contact whoever runs the server, in this case the supplier's IT staff, and ask them to check its encryption and update it.